What caps the speed of a large Claude API job that no longer sends its work serially? Take a backlog of meeting notes to summarize, with independent tasks running concurrently and several short notes packed into each request. At that point the finish time is bounded by rate limits. Packing also changes what the model reads, so the quality of each summary still needs checking on an eval.